Priya is an Owner on her software company's Claude Enterprise plan. Her platform engineers and her data analysts both use Claude Code, and the single configuration she manages for the whole company fits neither team well. She wants one setup for the engineers and a different one for the analysts.

Group-based Claude Code settings address this. On Enterprise plans, Owners can give each group of members its own Claude Code server-managed settings instead of one organization-wide configuration that applies to everyone. Priya can put the engineers and the analysts in separate groups and give each group a configuration of its own. The feature is generally available, except for organizations with HIPAA enabled, and setup starts in Claude Code managed settings.